**Function walkthrough (Python): picking displayable lines out of a Claude response**

This helper takes the `content` array of a Claude API response, parsed as dictionaries, and sorts the progress updates in it. Progress updates (beta) are notes that supported models, such as Claude Opus 5.6, write in `thinking` blocks between tool calls.

```python
INTERRUPTED = "This part of the response was interrupted before it finished."

def status_lines(content):
    lines, interrupted = [], False
    for block in content:
        if block["type"] != "thinking" or not block["thinking"]:
            continue
        if block["thinking"] == INTERRUPTED:
            interrupted = True
        else:
            lines.append(block["thinking"])
    return lines, interrupted
```

**When the filter is sound.** Treating every non-empty `thinking` block as an update is valid with `display: "updates"` plus the `thinking-display-updates-2026-08-18` beta. It is also valid with `type: "between_tools"` on Claude Sonnet 5.5, which takes no beta and yields no reasoning blocks.

**Other `display` values.** Under `"summarized"`, updates have text but look the same as reasoning, so both would land in `lines`. Under `"titles"`, an update holds at most one thinking title. Under `"omitted"`, the default on supported models, updates are empty and `lines` stays empty.

**Why blanks are skipped.** An update block can be empty with any `display` value, and it should produce no output. The function also never pairs lines with tool calls, since each call has at most 1 update and Claude can skip any.

**The sentinel.** A response that stops early can end in a placeholder update. Its text equals `INTERRUPTED` with `"updates"` or `"summarized"`. With `"titles"` a newline follows the sentence, so the equality test would miss it. With `"omitted"` the placeholder is empty and the flag never sets.